Mapping an all-staff group, or any other group containing Owners, to **User** is a mistake in Claude for Government. If a provisioned person is in several groups with role mappings, the outcome follows an order that is hidden from admins and can't be adjusted, so an Owner could end up as **User**. Seat tiers are resolved differently: among several tier-mapped groups, the deciding one is whichever ranks highest in the tenant's group priority.